Deleting the resources listed in an install's manifests is how some clusters finish leaving a Claude Enterprise MCP tunnel, and it happens only once the pods have disappeared. It takes the place of `helm uninstall`, which is dropped from the stop commands together with the preceding `&&`. For steps where the tool has no instructions of its own, the Helm ones apply. This path is for installs deployed with `kubectl apply`, including through Kustomize.